The Woodstitch plugin in the Claude marketplace, whose full name is Woodstitch — Human TTS & Voice AI Evals, offers four kinds of evaluation for text-to-speech audio. They are pairwise preference, MOS (mean opinion score), CMOS (comparative mean opinion score) and human-vs-AI detection. Paid human listeners do the judging blind, and according to the plugin's listing the results come with confidence intervals.